**Q: I'm new to Anthropic's financial-services repo on GitHub. Is there anything in it about how investment banking slides should be worded?**

Yes. The repository anthropics/financial-services contains a file titled IB Terminology Reference, where IB stands for investment banking. It belongs to the ib-check-deck skill of the pitch-agent plugin, and its full path is `plugins/agent-plugins/pitch-agent/skills/ib-check-deck/references/ib-terminology.md`.

The file has three parts. The first is a table of casual-to-professional replacements, such as "big deal" becoming "transformative transaction". The second lists language patterns to avoid, including contractions and first-person phrasing. The third gives preferred phrasing patterns for growth narratives, market position and strategic rationale.